Component methods in the Zoom Video SDK UI Toolkit come in show/hide pairs, and every method in a pair takes a container. The four pairs cover chat, users, controls and settings. One further method, `hideAllComponents()`, is called with no argument. The Zoom plugin's `ui-toolkit/web` skill lists all nine in its API reference.

```javascript
uitoolkit.showChatComponent(container);
uitoolkit.hideChatComponent(container);
uitoolkit.showUsersComponent(container);
uitoolkit.hideUsersComponent(container);
uitoolkit.showControlsComponent(container);
uitoolkit.hideControlsComponent(container);
uitoolkit.showSettingsComponent(container);
uitoolkit.hideSettingsComponent(container);
uitoolkit.hideAllComponents();
```